When a pilot moves from planning to flying, a drone-survey assistant swaps its instructions and tool list, and the Claude API prompt cache starts over. Most edits to `system` or `tools` have an append-only form that keeps the cached prefix.

For new instructions, add a mid-conversation system message, meaning a message with `role: "system"` inside `messages`, and leave the top-level `system` unchanged. To offer flight tools and retire planning tools, send `tool_addition` and `tool_removal` blocks without editing `tools`. For text that should not persist, such as a passing wind warning, use a turn-scoped reminder with `clear_at`.

All three add to the conversation without rewriting what came earlier. Availability of each form depends on the model, so the developer should confirm that the model behind the assistant supports a form before relying on it.